**My code expects one row per project and just hit a key collision. How do I work out what split the project?**

Multiple rows per project are expected in the Usage and Cost Analytics API (beta header `analytics-usage-cost-2026-08-24`). Compare the colliding rows' IDs and tag values:

- **Both match:** the request sets `time_bucket_width` (`timeBucketWidth` in Java and PHP, `TimeBucketWidth` in C# and Go) or groups by another dimension, so each period or combination has a row.
- **ID matches, tag value differs:** the project's value was set, changed, or removed during the range. Every value with usage or cost gets a row.
- **IDs differ:** the project was upgraded, and reports can list it under a `claude_proj_` ID and a `chan_` ID.